**How to turn on compaction in the Anthropic Python SDK**

Compaction is a beta Claude API feature that lets the server summarize the older part of a conversation automatically. These steps add it to a Python chat function.

1. Confirm the model. Supported models are Opus 4.6+, Sonnet 4.6+, and Fable / Mythos 5, 5.1 and 5.2. The example uses `claude-opus-5-6`.
2. Call `client.beta.messages.create` and pass `betas=["compact-2026-01-12"]`.
3. Add `context_management` with one edit of type `compact_20260112`. The beta name uses hyphens, while the edit type uses an underscore and an unbroken date.
4. Store `response.content` whole as the assistant turn. The API returns a `compaction` block that must go back with subsequent requests.

```python
import anthropic

client = anthropic.Anthropic()
messages = []

def chat(user_message: str) -> str:
    messages.append({"role": "user", "content": user_message})

    response = client.beta.messages.create(
        betas=["compact-2026-01-12"],
        model="claude-opus-5-6",
        max_tokens=16000,
        messages=messages,
        context_management={
            "edits": [{"type": "compact_20260112"}]
        }
    )

    messages.append({"role": "assistant", "content": response.content})

    return next(block.text for block in response.content if block.type == "text")

print(chat("Help me build a Python web scraper"))
print(chat("Add support for JavaScript-rendered pages"))
```

The function returns extracted text for display, but the history keeps every block. No call in this code asks for a summary. Summarization happens server-side once input tokens reach the trigger, 150K by default, so two short turns like these will not set it off.